Anthropic's Founder's Playbook says Claude can help a Scale-stage startup build its foundational go-to-market (GTM) resources from scratch. It lists market segmentation, messaging architecture, analyst relations strategy, sales playbooks and investor-facing metrics narratives. Public investors, enterprise buyers and Wall Street analysts each have their own vocabulary and judge a company by their own standards, so the playbook describes Claude's job as translating the product's value propositions into a product marketing approach relevant to each audience segment.